Before a risky operation proposed by Claude runs in a workbook, the user is asked to confirm it. Reading that request closely matters most when the file came from an external source, since outside files can hide instructions, called prompt injections, that manipulate the add-in into extracting data, modifying records, or performing destructive actions. This confirmation step is part of Claude for Excel, Anthropic's add-in for Excel.